# Runbook: an exposed self-hosted Agent Proxy machine

The self-hosted Agent Proxy, run through Claude Code, forwards the requests of sessions on your own runners. Use this runbook when more than its Agent Proxy key may have been exposed, for example the proxy's other files, its Kubernetes Secrets, or its cloud identity. In that case, assume that everything the proxy held or saw is exposed. The response has three stages, taken in order.

**Stage 1: cut off the old proxy**

1. For each environment secret, follow the steps for a suspected compromise, but wait to start new runners.
2. Revoke the Agent Proxy key in **Organization settings > Cloud environments**.
3. Shut the old proxy down.
4. Remove the access of its cloud identity.

**Stage 2: rotate credentials**

Rotate every credential that the old proxy was able to read. The list includes:

- credentials saved in bundles
- the credentials of each connector that was added without a bundle
- sign-ins that sessions sent through the proxy

**Stage 3: build a replacement**

Set up the new proxy on a new VM or a new pod. Give it a new key, new certificate authorities (CAs), and a new cloud identity if it needs one. The old proxy's files and its backups must not be reused. Apply your settings and your request hook again, taking them from copies that were kept off the old machine.

New runners start last, after the three stages are otherwise complete, and the old CAs must be removed from them.